**If Claude's JSON ever misses my schema, can the API tell me? I'm weighing structured outputs for a recipe parser.**

It can, depending on the model. With structured outputs or strict tool use on the Claude Messages API, a response might in rare cases not match the schema that you supplied. On models later than Claude 5.5, the response can flag this by setting `stop_reason`, the field that says why generation ended, to `schema_enforcement_failed`.

When that value appears, throw the response away instead of parsing a recipe out of it. If it contains tool calls, leave them unexecuted.

```python
if response.stop_reason == "schema_enforcement_failed":
    return None  # discard; do not run its tool calls
```